A developer maintains a tutoring chat service in Go. On every student question, her code appends the new message to a growing slice and uploads the whole transcript again. After forty exchanges, each request carries forty exchanges of old text.

The Anthropic Go SDK (`anthropic-sdk-go`) offers message threads for this case. A message thread is a beta feature that keeps the conversation on the server, so each request sends only the new messages instead of the whole history. She creates one thread for a student's conversation with `client.Beta.Messages.NewThread(...)`, then calls `thread.Send` for each question and passes just that question. The earlier turns stay on the server, so her code no longer uploads them each time.